**The feature that stops working when web search is off**

Turning off web search in the Claude apps affects more than ordinary lookups. Claude's agentic investigation feature, in which Claude runs a series of searches and decides what to examine next, cannot function unless web search is on. That dependent feature is Research, offered to Pro, Max, Team, and Enterprise subscribers on web, desktop, and mobile. Anyone planning to use Research should confirm beforehand that web search is enabled.